**Q: I'm an Admin on our Claude Team plan. Finance wants me to pay the latest invoice, swap our payment method and add three seats. Can I?**

An Admin can't do any of those three tasks. On Claude Team and Enterprise plans, billing belongs to two roles only: Owner and Primary Owner. That covers viewing and paying invoices, adding or modifying billing methods, and provisioning new seats. Users and Admins have none of these permissions, so as an Admin you cannot even view the invoice. Pass the request to an Owner or to your organization's Primary Owner. Adding seats is separate from inviting people: Admins can invite new members, but provisioning the seats is a billing permission.